`AgentDefinition` is the type in the TypeScript Agent SDK (`@anthropic-ai/claude-agent-sdk`) that configures a subagent defined programmatically. Two of its fields are required. `description` is a natural language description of when to use the agent, and `prompt` is the agent's system prompt. Every other field, such as `tools`, `model` or `maxTurns`, is optional, so the smallest valid definition holds just those two strings:

```typescript
const reviewer: AgentDefinition = {
  description: "Use for reviewing code changes",
  prompt: "You review code and report problems."
};
```